`output-128k-*` beta headers are unnecessary on Claude 4+ models, where 128k output tokens are native. The beta namespace is not needed either, so in the Anthropic C# SDK a long-output request stays on the non-beta `client.Messages` path. Two things are called for: using the streaming path, and raising the output limit on the request's `MessageCreateParams`:

```csharp
MaxTokens = 128000,
```